**Code review: a status line that expects a note before every tool call**

The Python function under review belongs to an agent on the Claude API that runs Claude Opus 5.5. Its requests set `display: "updates"` with the `thinking-display-updates-2026-08-18` beta header, and it reads the `content` array of the response JSON.

```python
def status_lines(content):
    lines = []
    for i, block in enumerate(content):
        if block["type"] == "tool_use":
            lines.append(content[i - 1]["thinking"])
    return lines
```

**The choice of feature is right.** Progress updates, a beta feature, are the brief notes that Claude writes between tool calls. An application can put them on screen and leave Claude's reasoning hidden. Under `"updates"`, every `thinking` block that has text is a progress update.

**The indexing is unsafe.** A tool call has at most 1 update before it, and Claude Opus 5.5 can skip any of them. An update block can also be empty, and the interface should show nothing for it. This version selects blocks by their content:

```python
def status_lines(content):
    return [
        block["thinking"]
        for block in content
        if block["type"] == "thinking" and block["thinking"]
    ]
```

**The effort change in the same pull request affects this feature.** The author raised the effort level of the requests. At higher effort, Claude Opus 5.5 writes fewer progress updates, so the status line will change less often than it did before.

**The system prompt never mentions updates.** Asking for them there is one way to get more. A possible wording is: "The user follows your work on a status line. Write a short progress note before your tool calls." The corrected function is still needed, because any single tool call can arrive without a note.